A health-check dashboard at an ice rink shows a green light for each stored login, using the endpoint that validates OAuth credentials. The developer wants a light for the new skate-sharpening queue agent too.

That agent reaches its MCP server through a workload authorization grant, the Claude Managed Agents feature (beta, by request) that gives an agent access under its own identity. Its credential has type `wag`, and the validation endpoint for OAuth credentials doesn't support that type.

Check it with a session instead. Send a message that requires one of the server's tools, confirm the call if it needs approval, and look for an `agent.mcp_tool_result` event with the tool's output. Then look from the server's side: if the MCP server provides logs or a dashboard, check that the call appears under the agent you expect. Each agent's grant carries its own agent ID.